**`is_virtual`: two values that are disregarded**

`is_virtual`, in `updated_fields` of Claude Tag's `ccr_agent_updated` Activity Feed event, means that no one had stored a setting or attached a Bundle on the Slack channel or workspace before your API request. Its idea of a stored setting excludes two values. The first is the starting model of a code channel, which is a channel started from another channel. The second is a reply mode that a person picked in Slack, and this exclusion applies even when a read returns that mode. The Claude Tag API is in beta and available to Claude Enterprise organizations only.